**Design note: a weather assistant that calls the Claude Messages API without an SDK**

*Context.* The service builds JSON bodies for the Messages API itself and uses `claude-opus-5-6`. With no SDK in between, the team works from the raw request and response bodies, which also serve for debugging what the code sends.

*Opening request.* The first body states the tool and the question together. It sets `model` to `"claude-opus-5-6"`, sets `max_tokens` to 4096, lists the tool under `tools`, and puts the user's question in `messages` as a `user` message.

*Tool definition.* A tool is a function that the service runs when Claude asks for it. The service has one, and its entry in `tools` consists of a name, a description and a JSON Schema for the input:

```json
{
  "name": "get_weather",
  "description": "Get the weather forecast for a city.",
  "input_schema": {
    "type": "object",
    "properties": { "city": { "type": "string" } },
    "required": ["city"]
  }
}
```

The service stores this definition once and reuses it, because the follow-up request after a tool call repeats `tools` along with `model`, `max_tokens` and the original question. Only then does it append Claude's response content and the tool's result.

*Cost expectation.* Input tokens increase from the first request to the second. The later request is billed for four things: the tool, the question, the call that Claude made and the result. In one `get_weather` exchange the first response reported 610 `input_tokens` and the second reported 720. Estimates for a question that triggers the tool should count the input of both requests.